**Using `/context` when thrashing returns after `/clear`**

The `/context` command in Claude Code helps diagnose an `Autocompact is thrashing` error that comes back even after `/clear`. Compare its `Messages` row with the rows above it. If `Messages` is the largest row, a file or tool output in the new conversation is refilling the window, so read the file in chunks, run a focused `/compact`, or use a subagent. If the other rows together are larger, what loads at session start leaves too little room, and you should trim it.